Anyone running Claude Code on an API key, through a cloud provider, or on usage-based billing pays by metered request, and for them there is no option to wait for a limit reset. The option is likewise absent behind an LLM gateway when no claude.ai login is saved, because it depends on such a login being the credential in use. Even with that login, `-p` runs and background sessions lack the **Wait here, then continue automatically** row. That row starts the usage-limit wait, a feature of Claude Code v2.1.234 and later.